# How to move a Slack channel from Legacy to Claude Tag

Claude Tag is the current version of the `@Claude` Slack app, and the earlier Claude in Slack, labeled Legacy in the admin settings, is the retired version. Both are versions of one app, so the move is a change of setting and you don't uninstall anything from Slack.

These steps don't apply to a Team plan organization that has the single **Respond in channels** switch. That organization has no **Claude Tag version** controls and nothing to migrate.

**Why do it.** In a workspace paired with your Claude organization, a channel that remains on Legacy doesn't get answers. People who mention `@Claude` there see a notice or no reply at all.

**Steps**

1. Open **Claude's access > Channels** at `claude.ai/admin-settings/claude-tag?access=channels`.
2. Look at the **Changes from defaults** column. A workspace or channel set to Legacy shows **legacy Claude in Slack** there.
3. Open the page of that workspace or channel and go to its **Advanced** tab.
4. Set **Claude Tag version** to **New**.
5. Check the **Slack** page separately at `claude.ai/admin-settings/claude-tag/channels/slack`, because its row never shows the marker. If its **Advanced** tab shows **Legacy (disabled)**, set the version to **New** there too.

**A caution about Inherit.** The **Claude Tag version** setting also offers **Inherit**. That option works only when the workspace, or the **Slack** page above it, is set to **New**. For a channel that inherits the setting, make the change on the **Advanced** tab of its workspace's page.

You're done when the **Slack** page shows **New** and no row on the **Channels** tab shows **legacy Claude in Slack**.